**Reviewing a teammate's PR for Microsoft Foundry. There are apparently four similar-looking beta names for Claude's fallback credit. Do they all have to be present?**

One is sufficient. Fallback credit (beta, Messages API only) lowers the cost of retrying a refused request on another model, and on Microsoft Foundry its header requirement is met by any one of these:

- `fallback-credit-2026-07-01`
- `server-side-fallback-2026-07-01`
- `fallback-credit-2026-06-01`
- `server-side-fallback-2026-06-01`

That choice of four also holds on the Claude API, Claude Platform on AWS and Claude Models on Google Cloud (Anthropic managed). It doesn't extend to Amazon Bedrock, Amazon Bedrock (bedrock-runtime) or Claude Models on Google Cloud (Google managed), where only the two `fallback-credit` headers are listed.